EDEN, Basecamp Research's biological foundation model, designs antimicrobial peptides (AMPs), and the company's listing for the EDEN by Basecamp Research connector in the Claude marketplace reports two results for them. According to Basecamp Research, 97% of EDEN-designed AMPs are active in the lab. The company also states that one candidate showed efficacy in mice comparable to last-resort antibiotics. The connector itself is for research use only.